Every time a digital agency starts a client website project, someone creates a Claude Platform workspace and works through a setup checklist. One item, choosing whether Anthropic's reviewers can look at flagged content, often gets skipped, so the agency's workspaces end up inconsistent.

A workspace policy replaces that checklist item. The setting in question is Anthropic Human Review, in which a small, specialized team at Anthropic can review what automated safety monitoring finds in prompts and responses. It is on by default for new workspaces that use Anthropic-managed storage.

By setting a workspace policy on the organization's Data retention page (platform.claude.com/data-controls/retention), the agency can enforce Anthropic Human Review settings across its new workspaces. The same page is where an Organization Admin configures the setting for an individual workspace. Turning review off on Anthropic-managed storage requires Enterprise Data Controls, which is in beta.